Mixing two images and a question in one turn for the Claude API requires putting blocks of different kinds into a single Rust array. Each image or document block gets `.into()`, and the question is written with `ContentBlockParam::text`.

```rust
let chart = tokio::fs::read("chart.png").await?;
let question = MessageParam::user([
    ImageBlockParam::from_bytes(chart, Base64ImageSourceMediaType::Png).into(),
    ImageBlockParam::from_url("https://example.com/photo.jpg").into(),
    ContentBlockParam::text("How do these compare?"),
]);
```

The function that accepts this mixed array in the Anthropic Rust SDK (beta) is `MessageParam::user`.